A solutions engineer runs a setup script before each training workshop, and it sometimes dies halfway because a name is already in use. He wants a warning up front. The script uploads custom skills, which are instruction folders for Claude, and their display titles cannot be duplicated. The Claude Cookbook custom Skills tutorial (published October 15, 2025) checks before uploading: it lists the workspace's custom skills, compares each `display_name` with the titles about to be created, and collects the matches. In the Anthropic Python SDK:

```python
skill_titles_to_create = [
    "Financial Ratio Analyzer",
    "Corporate Brand Guidelines",
    "Financial Modeling Suite",
]
conflicting_skills = []
for skill in client.skills.list(source="custom").data:
    if skill.display_name in skill_titles_to_create:
        conflicting_skills.append(skill)
```

Deleting the matches is optional, and the tutorial leaves that step commented out. If he does call `client.skills.delete(skill.id)`, all versions of that skill are deleted too.